A systems administrator at a media company is switching the firm's sign-in provider and needs to update how staff log in to Claude. She holds the Admin role in the company's Claude Enterprise organization, yet she cannot manage the login setup. This task falls under the security and data controls that exist on the Claude Enterprise plan only. Owners and the Primary Owner can manage SSO (single sign-on) and authentication, request audit logs, manage data retention controls and manage feedback settings. Users and Admins cannot do any of these. An Owner or the Primary Owner can make the SSO change or modify her role to Owner. The Owner role covers all four controls, while data exports remain limited to the Primary Owner.